**Can we get audit logs from Office agents into our own monitoring stack? We already run a SIEM and I'd like everything in one place.**

Yes, provided your deployment qualifies. Office agents can route their full audit telemetry to a custom OpenTelemetry (OTEL) collector, which is an endpoint your organization runs to receive telemetry. Once the data lands there, your organization has complete control over retention, encryption, and integration with your SIEM or observability platform.

Two kinds of deployment can use a custom collector. The first is Claude Enterprise organizations. The second is direct-provider deployments, which authenticate against their own model provider: Amazon Bedrock, Google Vertex AI, or a gateway. The setup steps differ depending on which way your organization authenticates with Claude.